Mateo is a computer science student on Claude's Free plan. His class assignment lives in a private GitHub repository, and he assumes that getting Claude to read it would require a paid subscription or making the code public.

Neither is necessary. Claude's GitHub integration, which lets Claude read repository code in a chat or project, is available on every plan, Free included. It handles public repositories, and it handles private ones too, provided the user grants Claude access to them. Mateo connects his GitHub account to Claude and picks his assignment repository. Because it is private, Claude needs permission first, which he gives on the Claude GitHub App installation page on GitHub by allowing access to that specific repository. He then picks the repository again.